**How truncators and normalizers show up in a request diff**

Code that cuts down tool results in past turns leaves a recognizable trace when two Claude API requests are compared with the diff script `prefix_diff.py`: `messages[i] (user) content[j] (tool_result) changed at char N`. Input normalizers, and `to_dict` applied to tool calls, produce `content[j] (tool_use) changed` instead. Each alters history that replayed `thinking` blocks are checked against under preserved thinking. The first break is named `tool_results_rewritten`, the second `tool_use_rewritten`.